The `bar-prep-questions` skill in the law-student plugin of Anthropic's claude-for-legal repository tells Claude to flag any weak subject in the student's practice profile that the student's exam does not test. Its example is Secured Transactions for a student in a NextGen Bar Exam jurisdiction, where it is not a standalone subject. In that case Claude offers three choices: (a) skip it, (b) drill the UCC Article 9 concepts that may appear inside integrated NextGen questions, or (c) drill it anyway out of curiosity or to audit the area.